**Q: I assumed server-side `fallbacks` was a per-request option, so I added it on turn three of a message thread. Why did I get a 400?**

On a thread, its presence has to stay consistent. A message thread (Messages API beta, header `message-threads-2026-08-12`) stores the conversation on the server across requests, and on the Claude API you send `fallbacks` on every request of that thread or on none. Adding it partway through, or dropping it, returns a 400 with `error_code` `thread_fingerprint_mismatch`.

The value of `fallbacks` may change from request to request. To go from no fallbacks to having them, start a new thread: send the full conversation with `"thread": {"type": "create"}` and `fallbacks`, then include the field on each continue request. The 400 used no tokens and left your thread unchanged.